**Can I auto-install Anthropic's own plugin marketplaces in Claude Desktop on 3P without looking up a commit SHA?**

For four of them you can: `anthropics/knowledge-work-plugins`, `anthropics/financial-services`, `anthropics/claude-for-legal`, and `anthropics/life-sciences`. Use a `github` entry and omit `ref`. All devices then track the latest version that Anthropic publishes.

```json
{
  "source": "github",
  "repo": "anthropics/life-sciences",
  "installationPreference": "auto_install"
}
```

Two cases fall outside this exemption. An entry for one of these four repositories that names a branch or tag in `ref` needs a full commit SHA in its place. And `anthropics/claude-plugins-official` requires a full commit SHA in every case, whether or not you would have set `ref`.